**An employee emailed me asking for more Claude budget. How does that get into the approval queue?**

*New admin at a Claude Enterprise organization. I'd like every ask tracked in one place.*

Send the employee back to claude.ai and have them click **Request more usage**. That click creates a spend limit increase request, which starts with status `pending` and waits for admin action.

You can't enter it on their behalf through the Spend Limits API, because requests are not created there. The API handles the admin side: `GET /v1/organizations/spend_limit_increase_requests` lists requests, and the `/{id}/approve` and `/{id}/deny` endpoints under that path resolve them. You need an Enterprise Admin API key, with `read:spend_limits` for the `GET` call and `write:spend_limits` for the two `POST` calls.